A code-review bot has been switched over so that its tools run on the team's own hardware. The developer kept the session setup that attaches a GitHub repository and an uploaded style guide, and the API now answers with a 400 error.

Self-hosted sandboxes in Claude Managed Agents (beta), which execute an agent's tool calls on infrastructure you control, accept a single kind of session resource: `memory_store`. A session on a self-hosted environment that includes a `file` resource or a `github_repository` resource is rejected. The fix is to remove both from the session, keep any memory stores, and stage input files for the session as a separate step. Running the review on a timer doesn't get around the limit, since scheduled deployments that target a self-hosted environment are held to the same rule.